A member with no limit for one period is not necessarily uncapped, because spend-limit periods resolve independently and another period may still set a ceiling. In the `anthropic_effective_spend_limits` data source of the Anthropic Terraform provider, the absence of a limit for a row's `period` shows up as `null` in `items.amount`. Otherwise that attribute is a non-negative integer decimal string counted in the minor unit of `currency`, such as cents for USD.

```hcl
data "anthropic_effective_spend_limits" "report" {}

output "rows_without_limit" {
  value = [for r in data.anthropic_effective_spend_limits.report.items : r if r.amount == null]
}
```